**`P1` (MCP SDK priority label)**

`P1` is a priority label in Model Context Protocol (MCP) SDK repositories that marks a significant bug affecting many users. It sits below `P0`, which is reserved for critical core functionality failures or high-severity security issues, and above `P2`, which covers moderate issues and valuable feature requests. As with the other priority labels, `P1` is applied only if the issue is actionable.